**The reinstall failed: how to try again**

A failed install during a sandbox chart reinstall of self-hosted Claude Managed Agents is handled by correcting the cause and running the same step over. Starting clean with `helm uninstall` is the wrong move, as the sandboxes' network policies would be deleted. Look at what went wrong: if nothing but `.spec.replicas` conflicts, add `--force-conflicts` to `helm install`. Check your history as well. A Helm 4 user who first installed from the archive's Kustomize overlay needs `--server-side=false` on `helm install`.